Priya maintains one of the Model Context Protocol (MCP) SDKs and has watched several specification releases from the side. She would like to run one herself and wonders whom she has to ask. The role she wants is release manager, and the MCP project has two of them, a primary and a secondary. Both are drawn from the project's Maintainers, so Priya is eligible and can nominate herself.

She gets the role if more than half of the Core Maintainers, the project's technical leadership, vote for her. Lead Maintainers are part of that voting group, but emeritus members are not. The same route covers a vacancy: if a release manager becomes unavailable, Core Maintainers can choose a replacement through the same nomination and vote.